PR Steward can push fixes to pull requests, and Claude Code Review can be skipped on those pushes. An organization uses this option to pay for fewer reviews in repositories where PR Steward pushes fixes. Code Review spend depends partly on how many reviews run, so leaving PR Steward's pushes unreviewed lowers that count.